# Routing rules in Claude for Government

A Claude for Government tenant can hold several organizations, and routing rules decide which one each person joins. Tenant administrators manage them on the Identity and access page. Every rule has the same shape: "if a person matches this condition, place them in this organization."

Routing has no catch-all. The tenant has no default organization and no fallback, so a new person who matches no rule is refused. A tenant with no rules at all admits no new person, and the page shows a banner saying that no routing rules are configured. A second check also applies to newcomers: sign-in refuses a new person whose email domain is not among the tenant's verified domains.

## Two ways in, two lists

A person reaches the tenant either by signing in or through the agency's directory, and each route has its own list of rules.

- **Sign-in rules** run every time a person signs in.
- **Provisioning rules** run when the directory creates or updates someone through SCIM, the standard protocol that identity providers use to push users and groups to a connected service. A change to these rules takes effect after it is saved, with no wait for the next directory sync.

## How a list is read

Both lists are ordered. Claude for Government evaluates the rules from top to bottom and uses the first one that matches, so a rule's position is its priority. When a person belongs to two synced directory groups that each have a provisioning rule, the rule nearer the top decides their organization. Duplicates are not allowed: the sign-in list holds one rule per condition, and the provisioning list holds one rule per group.